**Customers on our site open new tabs constantly and sometimes hit refresh in the middle of a support call. Does either of those kill a Zoom Cobrowse session?**

The Zoom Cobrowse SDK handles both cases. Opening new tabs does not end the session, a behavior called multi-tab persistence. A page refresh triggers auto-reconnection, and the session recovers within a 2-minute window. Refresh reconnection does have a prerequisite: third-party cookies must be enabled. The SDK also emits real-time events when session state changes, so your code can follow what is happening. These behaviors are listed in the zoom-cobrowse-sdk skill of the Zoom plugin in Anthropic's knowledge-work-plugins repository.